**Q: I tapped a row in my html-plan call tree and nothing opened. Other rows show code just fine. What's going on, and how do I handle functions I haven't written yet?**

In html-plan's `doc-calls` block, a tap opens the code at that row's location. Pack, the tool that bundles the page into one file, embeds ±6 lines when it can find the file through `--root <repo>` or `ref="<sha>"`, so every row should carry `@ path:line`. A file that does not exist yet opens nothing.

For a new function in an existing file, the html-plan skill says to cite the line it goes after. In either case, give the important one a level-3 claim (the "Where?" level of the plan tree) containing a sketch. With `at="path:line"` on that `doc-claim` matching the row, the tap opens the claim as well.